**Q: Why didn't the support-desk example touch the claims agent, given the kit is about moving to a single loop?**

In the as-tool plan for the support-desk example in anthropics/single-agent-loop-kit, the `claims` subagent was flagged, not edited, and its handoff stays. Two reasons are given. Harbor Mutual, the outside insurer in the example scenario, runs it, not Tamberwick. It must also hold the conversation with the customer itself over several turns. The plan does not treat the requirement as fully settled, though. It asks Harbor Mutual to confirm that the claim record has to be the customer's own conversation with its agent, because that requirement appears only as a code comment at `subagents.py:67-70` and not as a contract the plan's authors can read.